An install count of 212,522 appeared on one plugin listing in the claude.com marketplace, under the label "Installs". The plugin behind that figure brings language server capabilities to Claude Code for TypeScript and JavaScript development and carries the tagline "TypeScript/JavaScript language server for enhanced code intelligence." Its name in the marketplace is TypeScript LSP.